Telling a repeat from a new delivery takes an identifier that changes between deliveries and stays fixed across a retry. Inference hooks, limited to Claude Enterprise organizations, has one such retry case: Anthropic tries again exactly once, after 100ms, and only if the attempt to connect to your AI security server fails. After the server has responded, no retry follows. The second attempt reuses the first attempt's identifier, so a server can treat that identifier as an idempotency key and deduplicate on it. It arrives in the `webhook-id` header.